`~~office suite` is the placeholder in the legal plugin of Anthropic's knowledge-work-plugins repository for the office suite that a user connects. Microsoft 365 is the MCP server included for this category, and Google Workspace is listed as another option. Like the plugin's other `~~category` placeholders, it names a kind of tool and not a particular product.